Will the session end with one thing that can be checked, or will it keep fielding input from people? In Claude Managed Agents the answer decides how the session starts. An agent asked to build a dataset, write a report, open a PR or produce some other single artifact is started with an outcome and a rubric of grading criteria. An agent that chats, takes steering from a human, or handles a run of requests gets a conversational kickoff, and individual answers are not each given an outcome.